Conversations in a travel agency's itinerary agent run long, so its C# developer has been deleting old tool results from the message list by hand. He learns that the Claude API's context editing feature, which is in beta, can clear earlier tool uses. His code calls `client.Messages.Create`, and he is unsure where the beta types live.

Anthropic's C# SDK keeps beta features on a separate route. Anything behind an `anthropic-beta` header goes through `client.Beta.Messages.Create(...)` with types from `Anthropic.Models.Beta.Messages`, in place of `client.Messages` and `Anthropic.Models.Messages`. The request keeps the same overall shape. Both namespaces define `MessageCreateParams`, so he picks the one matching the client path.

```csharp
using Anthropic;
using Anthropic.Models.Beta.Messages;

AnthropicClient client = new();

var response = await client.Beta.Messages.Create(new MessageCreateParams
{
    Model = "claude-opus-5-6",
    MaxTokens = 4096,
    Betas = ["context-management-2025-06-27"],
    ContextManagement = new BetaContextManagementConfig
    {
        Edits = [new BetaClearToolUses20250919Edit()]
    },
    Messages = [ new BetaUserMessageParam { Content = "Plan four days in Lisbon." } ],
});
```